Device stock for the ACME Mobile portal comes from `merchant_inventory.json`, daily base motion from `merchant_metrics.json`, and the weekly per-plan series, rate card and cohorts from `merchant_subscribers.json`; `merchant_campaigns.json` and `merchant_messages.json` complete the portal's inputs. The storefront loads five others: `catalog.json`, `users.json`, `orders.json`, `policies.json` and `memory-seed.json`. A session id represents either a demo profile or the single merchant, which is managed by shared `demo_common/` host code. The ten fixture files sit in the `data/` directory of the telecom example in anthropics/commerce-agents.